**Two kinds of writing: Claude Science compared with Cowork and Microsoft 365**

Anthropic's Claude Science product guide assigns research writing to Claude Science and assigns adjacent document and regulatory work to two surrounding Claude surfaces, Cowork and Microsoft 365.

**Writing in Claude Science.** These tasks sit in the guide's "Polish and publish" stage.
- Figures are iterated surgically in plain language, and each version is saved.
- Methods sections are drafted from the artifact's provenance bundle.
- Manuscripts are drafted and edited with live LaTeX and Markdown rendering.
- Progress reports and briefings for the PI (principal investigator) are synthesized from session history and lab notes.

**Writing in Cowork and Microsoft 365.** The guide says these surfaces pick up the document load once results leave the lab.
- Protocols and synopses are drafted against the sponsor shell.
- CSR (clinical study report) sections are drafted from TLFs (tables, listings and figures).
- CTD (Common Technical Document) modules are authored, with gap analysis against current guidance.
- SAE (serious adverse event) narratives are drafted and put through quality control.
- Medical information responses are drafted.
- SOPs (standard operating procedures), deviation write-ups and inspection-readiness summaries are also covered.

**How the lists differ.** The starting materials named for Claude Science include the provenance bundle, session history and lab notes, while those named for the second list include the sponsor shell, TLFs and current guidance. The second list also carries a stated condition: qualified human review happens before anything enters a regulated record.